**Briefing: the Mergify plugin in the Claude marketplace**

Mergify is one of the plugins listed in the Claude marketplace, at claude.com/marketplace/plugins/mergify. The listing names Mergify as its maker, so the plugin and its maker share a name.

*What it provides.* The plugin supplies skills for the Mergify CLI. CLI stands for command-line interface, a tool operated by typing commands in a terminal. The stated purpose of the skills is to let Mergify be managed directly from the terminal.

*What the skills cover.* The listing names five areas of work:

1. Merge queues
2. Stacked pull requests, which the short description abbreviates as "stacked PRs"
3. Test Insights, with flaky tests and quarantine named as its topics
4. Merge protections
5. Mergify configuration, shortened to "config" in the short description

*How the listing words it.* The one-line summary reads: "Mergify CLI: manage merge queues, stacked PRs, Test Insights, merge protections, and config from the terminal." The longer description repeats the same five areas in the same order. It adds that the plugin consists of skills, that the Test Insights work involves flaky tests and quarantine, and that the configuration in question is Mergify's own. Both versions end on the same point about where the work happens, which is the terminal.